Taking Jira Cloud issues out of their epics is done with a `POST` to a path that has `none` where an epic's ID or key would go: `/rest/agile/1.0/epic/none/issue`. The opposite operation, placing issues in a particular epic, names that epic in the path and uses `POST /rest/agile/1.0/epic/{idOrKey}/issue`. The jira-api skill in Anthropic's claude-tag-plugins repository documents this pair as part of the Jira Agile API.

```
POST /rest/agile/1.0/epic/none/issue
POST /rest/agile/1.0/epic/{idOrKey}/issue
```